A consultant named Amara helps clients set up planning in Pigment, and her weeks mix very different jobs: answering data questions, fixing totals, reviewing old builds, drawing custom visuals. She wonders which of these the Pigment plugin for Claude is equipped to handle.

The plugin's page in the Claude marketplace names the skills it comes with. Among them are these six:

- aggregating-view-data
- analyzing-pigment-data
- architecting-multi-application-solutions
- auditing-a-pigment-application
- building-a-full-application
- building-pigment-frames

Each matches a part of Amara's work. Totals and subtotals in a View fall to aggregating-view-data, and exploring existing data to analyzing-pigment-data. Splitting work across applications belongs to architecting-multi-application-solutions, reviews to auditing-a-pigment-application, from-scratch builds to building-a-full-application, and custom-coded full-page visualisations to building-pigment-frames.